**No file copying on a Slurm cluster**

Nothing needs to be copied to or from compute nodes when the working folder sits on their shared filesystem and Claude Code is started from it on a login node. The compute nodes must also be able to activate whatever environment or container holds the design tools. The user notes the line that activates it in `TOOLS.md`, together with the partition and any additional `sbatch` options. This is how Binder Gauntlet (anthropics/life-sciences) arranges Route B, its cluster route, for Slurm.